**Which field holds the KMS details when updating an external key?**

*We've been running CMEK configs for a while and need to adjust the KMS connection info on one. What parameter is that, and which clouds does it cover?*

That is `provider_config`, a body parameter of the Claude API's Update External Key endpoint, `POST /v1/organizations/external_keys/{external_key_id}`. It carries the KMS provider identity and the auth coordinates. It is optional and takes one of these:

- `AWSExternalKeyConfig`
- `GCPExternalKeyConfig`
- `AzureExternalKeyConfigParam`
- null

Check whether the config is in use first. After any workspace references it, `provider_config` cannot be changed, because existing encrypted data needs the config for decryption. For a Google Cloud key, the provider and `key_name` are never changeable, referenced or not.